The file `/etc/mcp-gateway/config.yaml` turns up inside a container that is not called `mcp-gateway`, which can look like a mismatch when you deploy MCP tunnels on Claude Platform (research preview). Helm values prefixed with `gateway.config.*` raise the same question. Both configure the component whose image, Compose service and Helm container are named `mcp-proxy`. Its canonical name is simply the proxy: the Anthropic component that routes each request to an MCP server in your private network.